A small accounting firm's developer wants an agent that reconciles spreadsheets using files and a shell. The job involves no web pages, and nobody wants to click approve on every step.

With Claude Managed Agents, the recommended setup enables the prebuilt `agent_toolset_20260401`, turns off its two web tools, and uses the `auto` permission policy, under which the server evaluates each call and runs it, denies it or pauses for approval. A bare toolset entry enables all eight tools, so `web_fetch` and `web_search` have to be disabled by name in `configs`, the list of per-tool overrides:

```json
{
  "tools": [
    {
      "type": "agent_toolset_20260401",
      "default_config": { "enabled": true, "permission_policy": { "type": "auto" } },
      "configs": [
        { "name": "web_fetch", "enabled": false },
        { "name": "web_search", "enabled": false }
      ]
    }
  ]
}
```

That leaves `bash`, `read`, `write`, `edit`, `glob` and `grep` enabled.